**I've connected my account to the GitHub plugin for Claude Code. What should I type to try it out?**

The plugin's listing in the Claude marketplace suggests several prompts to start with. For code review, try "Review the latest PR on my project", where PR means pull request. To check your workflows, use "Show me failed GitHub Actions runs". The search example is "Search for repositories about machine learning", and "List open issues assigned to me" covers your own issues. Each one is an ordinary sentence, since the plugin is designed for natural interaction once a GitHub account is connected.